Users of a spreadsheet analysis chat flick a "thorough" toggle off and on before typing. The developer's code adds a notice on every click, leaving contradictory instructions in the history.

The Claude API orchestration-mode example (Python SDK, `claude-opus-5-6`) defers the notice. Orchestration mode is a session switch for parallel subagent work, announced through mid-conversation system messages: `system` entries in `messages` that follow a user turn, on supporting models and platforms. `ModeAgent.set_mode()` only updates state:

```python
def set_mode(self, mode_on: bool) -> None:
    if mode_on == self.mode_on:
        return
    if not mode_on:
        if self._mode_announced:
            self._exit_pending = True
    else:
        self._exit_pending = False
    self.mode_on = mode_on
```

Nothing is sent until the next user turn. An exit notice is queued only if the mode was already announced to the model. Switching back on before that turn clears the pending exit, so a quick off-and-on produces no exit notice.